**Decision guide: what to do next in an Android Zoom Meeting SDK build**

The `zoom-meeting-sdk-android` skill belongs to the partner-built Zoom plugin for Claude in Anthropic's anthropics/knowledge-work-plugins repository. Its guidance settles several choices that come up while embedding Zoom meetings in an Android app.

**Does the task fall within the skill?** It does if it concerns a native Android app and involves any of these: the Meeting SDK's default or custom UI, PKCE (Proof Key for Code Exchange) together with SDK authentication, the flows for joining or starting a meeting, or integration with the Meeting SDK API.

**Has the app joined or started a meeting successfully yet?** If not, use the default UI. The skill recommends it for validating that first success.

**Is it time for a custom UI?** Check authentication, meeting state transitions and permissions. The skill's advice is to switch once all three are stable. An app whose permissions handling is still unreliable therefore stays on the default UI, even if authentication already works.

**Is the failure a signature or JWT mistake?** A JWT is a JSON Web Token. For these errors the skill directs Claude to chain with two other files: the Zoom plugin's OAuth skill at `../../oauth/SKILL.md` and the Meeting SDK signature playbook at `../references/signature-playbook.md`. Both paths are relative to the Android skill's directory.

**Is a fast check needed?** Open `RUNBOOK.md`, which ships with the skill. It is a checklist for preflight and debugging, described as taking 5 minutes.